Since Hannah scaled her research agent from one server to three, some stored conversations come back with turns in the wrong order, and the longest ones take more and more time to load.

Her app uses the reference S3 `SessionStore` adapter from the Claude Agent SDK for TypeScript examples, which stores a transcript as part files. Each `append()` writes a new part, and `load()` lists, sorts and concatenates them. Ordering depends on the client-side wall clock, so multiple writer instances with clock skew above 1 second may produce out-of-order `load()` results. The remedies are to sync clocks with NTP or to use a single writer per session.

The slowness has a different cause. For sessions with more than 1000 part files, `load()` paginates correctly, but latency grows linearly. Periodic compaction of the parts is worth considering. The adapter is reference code, not maintained as production code.